A desk assistant collects early write-ups from several analysts, each laid out differently, and the portfolio managers complain that they cannot find anything quickly. A fixed layout exists in the morning-note skill of the earnings-reviewer plugin in Anthropic's anthropics/financial-services repository. Its template is meant to be readable in 2 minutes and opens with this header:

```
**[Date] Morning Note — [Analyst Name]**
**[Sector Coverage]**
```

Four sections follow in order: Top Call, Overnight/Pre-Market Developments, Key Events Today, and Trade Ideas. The last is marked "(if any)", so it appears only when the analyst has an idea to offer. Notes drafted on this template put the date, author and sector at the top and keep each kind of content in the same position, which gives the assistant's readers one layout.